Which model should run a very long Claude API conversation if its early turns are to be condensed by the server? The choice has to come from three groups: Sonnet from version 4.6 onward, Opus from version 4.6 onward, or Fable / Mythos in versions 5, 5.1 and 5.2. Those are the models that support compaction, the beta feature that summarizes earlier context once input tokens hit the trigger, which defaults to 150K. Both `claude-sonnet-5-6` and `claude-opus-5-6` qualify.